Turning a drafted email sequence into a working automation depends on the platform that will send it. With Klaviyo, Mailchimp, Customer.io or a similar email marketing tool connected, Claude is instructed to translate the branching logic into that tool's visual flow builder concepts, point out features like conditional splits, smart send time and A/B testing, and describe the flow or automation setup. The instruction comes from the email-sequence skill in Anthropic's Marketing plugin.